**Exposing a native C++ class to C# without native headers in the `.h` file**

To make a native C++ class usable from C#, a managed `public ref class` can hold a raw pointer to the native object and wrap its calls. The wrapper's header mentions the native type only through the forward declaration `class NativeClass;`. The real SDK header is pulled in by the implementation file, which also creates the object:

```cpp
// MyWrapper.cpp
#include "stdafx.h"
#include "MyWrapper.h"
#include "native_sdk.h"  // Include native headers in .cpp only!
```

The Zoom plugin's Video SDK Windows UI guide, in Anthropic's knowledge-work-plugins repository, calls this arrangement Pattern 1: Basic Wrapper Structure.